**Web tools stay open in self-hosted and `unrestricted` setups**

Running a self-hosted sandbox behind a firewall does not confine web search or web fetch in Claude Managed Agents (beta), since those tools run on Anthropic's servers. An `unrestricted` environment places no limit on them either. The gap is serious for fetching, where the requested URL can deliver data to the destination site. Whatever the environment type, give both `web_fetch` and `web_search` their own allowlist, keeping the fetch list to necessary sites. The field is `allowed_domains` (Java and PHP `allowedDomains`, C# and Go `AllowedDomains`).